**How do I upload my own Skill through the API?**

*I've built a Skill folder on my laptop and want it available through the Claude API. Which endpoint do I call?*

Use Create Skill. It is a `POST` request to `/v1/skills`, and it is listed among the beta endpoints in the Claude API reference. You send the Skill's files in the request body, and a successful call (status 200) responds with an object describing the Skill you just created, including its `id`.

```bash
curl https://api.anthropic.com/v1/skills \
    -H 'Content-Type: multipart/form-data' \
    -H 'anthropic-version: 2026-10-21' \
    -H "Authorization: Bearer $ANTHROPIC_API_KEY" \
    -F 'files[]=@/path/to/file'
```

Here curl issues the `POST` because of the `-F` option that attaches the file.